# How to Host a Hybrid Session with the Python Agent SDK

Use the hybrid pattern when a Claude Agent SDK session covers many interactions but sits idle in between. A personal project manager with occasional check-ins, deep research that pauses and resumes over hours, and a customer support agent that loads ticket history across interactions all have this shape. The container is ephemeral: it loads state from a `SessionStore` at startup, writes updates back, spins down when idle, and spins up again when the user returns.

**1. Arrange durable storage.** Ask whether your sandbox provider has durable volumes or only ephemeral disk. This pattern needs durable storage somewhere, either inside the sandbox or next to it.

**2. Configure a `SessionStore`.** This adapter persists session transcripts across hosts and can be an object store, a key-value store, a database, or your own adapter. It is mandatory here, since a container that shuts down without one takes its transcript with it.

**3. Look up the session ID.** Fetch it from your database by user.

**4. Resume with the shared store attached.**

```python
from claude_agent_sdk import query, ClaudeAgentOptions, SessionStore
import asyncio

user_input: str = ...
session_id: str = ...
session_store: SessionStore = ...


async def main():
    async for message in query(
        prompt=user_input,
        options=ClaudeAgentOptions(
            resume=session_id,
            session_store=session_store,
        ),
    ):
        ...


asyncio.run(main())
```

**5. Set the idle timeout.** Adjust your provider's idle timeout to match how often you expect users to come back.

`SessionStore` mirrors transcripts only. `CLAUDE.md` memory files and working-directory artifacts need a shared volume or a separate sync.